A bike-share support agent on Claude Sonnet 5.5 looks up docks and ride histories through tools. Its developer would like the model to begin without reasoning first, and turning thinking off with `"disabled"` is not an option: Claude Sonnet 5.5 rejects that value with a 400 error.

The setting that switches off up-front thinking is this one:

```
thinking: {type: "between_tools"}
```

The Models API shows which models accept it, under `thinking.types.between_tools.supported` in `capabilities`. Claude Sonnet 5.5 reports `true`. A model that reports `false` rejects `"between_tools"` with a 400 error, so the flag needs rechecking if the agent moves to another model.

`true` does not cover every request. The API can still refuse one for another reason, such as an effort level the model doesn't allow together with `"between_tools"`.